Up to 10 files, each no larger than 25MB, can accompany a message that the assistant sends to a Discord channel from Claude Code. They are given as absolute paths in the optional `files` parameter, and when the text is automatically split into chunks they go with the first one. Native threading uses another option, `reply_to`, set to a message ID, while `chat_id` and `text` give destination and content. The sent message ID(s) come back from the call. This is the Discord plugin's `reply` tool.